# Questions and answers: giving files to Claude Managed Agents

**How does my data get to the agent?**
It takes two steps. You upload the file through the Files API, and then you mount it in the sandbox of a session, which is where the agent reads and processes it. Claude Managed Agents is in beta and uses the beta header `managed-agents-2026-04-01`.

**Is the procedure the same everywhere?**
No. Amazon Bedrock is the exception, because sessions there get their files without the Files API.

**Which platforms offer Claude Managed Agents?**
Four do, and all four carry beta status: the Claude API, Amazon Bedrock, Claude Platform on AWS, and Claude Models on Google Cloud (Anthropic managed).

**Can one session hold more than one file?**
Yes. The `resources` array passed at session creation takes one entry for each file. In Python:

```python
resources = [
    {"type": "file", "file_id": "file_abc123", "mount_path": "/data.csv"},
    {"type": "file", "file_id": "file_def456", "mount_path": "/config.json"},
]
```

Each session supports 500 files at most.

**If I mount one upload in many sessions, do the copies use up my storage?**
They do not. Mounting produces a new `file_id` that refers to the session's own instance of the file, and such copies are not counted against your Files API storage limits.

**Does zero data retention (ZDR) apply?**
Claude Managed Agents is not eligible for ZDR. The single exception is self-hosted Managed Agents under Legacy ZDR. Sessions are stateful resources, and their transcripts stay until you delete them.